A museum's exhibit-planning agent looks up loan records through an outside collections server. The curator notices that the agent stops before every lookup and waits, although nobody configured it to.

That pause is the default in Claude Managed Agents (beta). The collections server is an MCP server, and its tools reach the agent through an `mcp_toolset` entry. In the API, an MCP toolset with no permission policy gets `always_ask`, which holds each call until you approve it. To change this, set `default_config.permission_policy` on the entry: `auto` lets the server allow, deny, or ask about each call, and `always_allow` skips checks, which suits only a trusted MCP server.

Amazon Bedrock has a different default. There, an MCP toolset sent without a policy gets `auto`, or `always_ask` where `auto` isn't available.